The founder of a board-game rules assistant never created extra workspaces, so everything runs in the default workspace that every Claude Platform organization has. He put a monthly cap on it, yet the bill passed that figure during a week of heavy prompt experiments in the browser.

A spend limit on the default workspace might not count or stop some of the usage there. The affected usage includes:

- Activity in the Claude Console, such as playground.
- Claude Managed Agents sessions.
- Claude Code or Claude Desktop usage when a member signs in with a Claude Console account and uses the default workspace.

His playground experiments fall under the first item. The organization's spend limit applies to all of this usage, so it is the cap for him to rely on here.